Amara, a real estate agent, heard from a colleague that she could register for an app in the same step as connecting it to Claude. On her phone, the option isn't there.

Signing up while connecting is part of Sign in with Claude (beta) and works on the web and in Claude Desktop. Only some apps offer it. "No account needed" and "Continue with Claude" don't appear when:

- she is using Claude Mobile;
- she is in an Enterprise organization;
- the app first asks for a setup detail, such as a region;
- the app is already in her connectors list, even if she never finished connecting it. In that case she removes it and connects again.

Amara's first fix is switching to the web or Claude Desktop. She may also be able to use "Sign in with Claude" on the app's login page, if it has the button.